After an upgrade, an operations analyst notices that a background notification script fires twice for each event on the host that runs his team's Claude Code sessions. His alert for an exiting runner has also gone quiet.

Two self-hosted runner changes in Claude Code 2.1.345 fit these symptoms.

Background hooks in the host's `settings.json` now run even if a project lists the same hook. A hook that appears in both the host's file and a project can therefore run twice, and the remedy is to list it in one place.

The release also changed log lines that alerts may match. These are the strings to look for:

```
account workload drained
RefreshToken call:
IssueSessionToken call:
```

The first is the one to match when a runner exits. He updates his alert patterns to use these strings.